**Q: We expose hundreds of internal microservice endpoints to Claude, and someone hand-picks which tools go in each request. The list grows constantly. What pattern fits this?**

Consider tool search. The Claude Cookbook recipe "Tool search with embeddings" (November 24, 2025) names both of your situations. One is a tool library that grows over time until manual curation becomes impractical. The other is support for domain-specific APIs with hundreds of endpoints, such as database operations, internal microservices and third-party integrations.

The pattern treats tools as discoverable resources. Claude calls a `tool_search` tool with a natural language query, your code uses embeddings to find relevant tools, and their definitions come back in the tool result. The recipe's Python implementation runs the search client-side and sends the beta header `anthropic-beta: advanced-tool-use-2025-11-20`.